Two needs point to two tools when monitoring Cowork and Claude Code. Receiving individual events on your own infrastructure while activity is happening is what OpenTelemetry (OTEL) logging provides. Pulling a whole session's retained transcript from Anthropic later is what the Compliance API session endpoints provide. Prompts and responses can be obtained either way, and when session content is the goal, Anthropic's recommended choice is the Compliance API.